**The Docker Compose condition in "Stop serving the old certificate"**

On Docker Compose, "Stop serving the old certificate" is a per-host check for a Claude Enterprise MCP tunnel whose supplied server certificate was renewed from a new certificate authority (CA). A host passes if its containers were created again after you copied the new files. It also passes if this command, run in the deployment directory, shows `TLS certificate reloaded` with a time after that copy:

```bash
docker compose logs --since 1h mcp-proxy
```

Continue to the tool-call test only when every host passes.